The beta named `compact-2026-09-04` enables compaction on demand for Claude on Amazon Bedrock's `bedrock-runtime` endpoint. With `compaction={"type": "summarize"}` in the same request, the conversation in `messages` is summarized. This Python example uses Claude Opus 4.6, so it needs the last major SDK version before API version `2026-10-21`: `pip install -U "anthropic[bedrock]<2"`.

```python
from anthropic import AnthropicBedrock

client = AnthropicBedrock(aws_region="us-west-2")

response = client.beta.messages.create(
    model="global.anthropic.claude-opus-4-6-v1",
    max_tokens=16000,
    betas=["compact-2026-09-04"],
    messages=[
        {"role": "user", "content": "Name the main entities for a recipe app."},
        {"role": "assistant", "content": "Recipe, Ingredient, and Step."},
        {"role": "user", "content": "Now suggest field names for Recipe."},
    ],
    compaction={"type": "summarize"},
)
print(f"Stop reason: {response.stop_reason}")
```